# Worked Example: A Hook Reads the Advanced Settings Template

This example runs the bash hook from the plugin-settings skill (plugin-dev toolkit, repository anthropics/claude-plugins-official) against that skill's advanced configuration template for a Claude Code plugin. The file `.claude/my-plugin.local.md` begins with this frontmatter, the YAML settings block between `---` lines:

```markdown
---
enabled: true
strict_mode: false
max_file_size: 1000000
allowed_extensions: [".js", ".ts", ".tsx"]
enable_logging: true
notification_level: info
retry_attempts: 3
timeout_seconds: 60
custom_path: "/path/to/data"
---
```

The sample mixes booleans, numbers, a quoted string and an inline list, showing the kinds of values such frontmatter can hold. The hook script is:

```bash
if [[ ! -f ".claude/my-plugin.local.md" ]]; then
  exit 0  # Not configured, skip hook
fi

FRONTMATTER=$(sed -n '/^---$/,/^---$/{ /^---$/d; p; }' ".claude/my-plugin.local.md")
ENABLED=$(echo "$FRONTMATTER" | grep '^enabled:' | sed 's/enabled: *//')

if [[ "$ENABLED" == "true" ]]; then
  # Hook is active
  # ...
fi
```

The opening test asks whether the settings file is absent. Here it exists, so the script continues. In a project without the file, the plugin counts as not configured and `exit 0` skips the hook.

Next, `sed` outputs what lies between the two `---` markers while deleting the marker lines. `FRONTMATTER` therefore holds the nine settings lines, from `enabled: true` to `custom_path: "/path/to/data"`.

To isolate one setting, `grep '^enabled:'` keeps the line `enabled: true`, and `sed 's/enabled: *//'` strips the key and the spaces after it. `ENABLED` becomes `true`, the comparison with `"true"` succeeds, and the hook's logic runs. Any other value would leave that logic unexecuted.